Two days after sharing an onboarding quiz built as a Claude artifact, a sales trainer corrected a wrong answer. He now wants to know who opened the quiz while the mistake was still in it, and he has been asking people one by one in chat.

His administrator can get this from the compliance activity feed of the Claude API, which records a `claude_artifact_viewed` activity when an artifact is viewed:

```
GET /v1/compliance/activities?activity_types[]=claude_artifact_viewed
```

Each activity names the artifact in `claude_artifact_id` and carries an `actor` for who viewed it. The field `claude_artifact_version_id` gives the version the user was served, which separates views of the old quiz from views of the corrected one. That field is filled in only when the version is known, so it can be absent or null, and those views can't be assigned to a version from this field.